A genealogy site lets users upload collections of family letters for analysis. Its upload check was written for an older Claude model and accepts up to 750,000 words, on the belief that this fills a 1M-token context window. The developer is now moving to Claude Sonnet 5.6 and wonders whether the check still holds.

It does not, because the conversion depends on the tokenizer, the component that turns text into tokens. The current tokenizer arrived with Claude Opus 4.7, and on it 1M tokens holds roughly 555k words, or about 2.5M Unicode characters. The figure of about 750k words per 1M tokens applies to models from before that change.

For the 1M-token window of Claude Sonnet 5.6, the check should work from about 555k words or 2.5M characters. Both numbers are approximations, so a cutoff somewhat below them is safer.